# Decision Guide: When to Go Back in the Problem Selection Workflow

In Anthropic's Bio-Research plugin, the scientific-problem-selection skill's Meta-Framework (Skill 9) names red flags that require returning to an earlier skill. Find the stage you have reached and check its conditions.

**After risk assessment (Skill 2), where assumptions are scored for risk from 1 to 5:**
- If risk-5 assumptions are more than 2 years out, return to Skill 1 (ideation) and reframe the problem.
- If more than 3 assumptions score risk 4-5, return to Skill 1 and simplify or change the approach.

**After impact assessment (Skill 3), where you select an optimization function and score yourself on both axes:**
- If you score LOW on both axes, return to Skill 1 and find a higher-impact angle.
- If there is an optimization function mismatch, return to Skill 1 and reframe the problem.

**After parameter strategy (Skill 4), where parameters are set as fixed or floating:**
- With more than 2 fixed parameters, the project is over-constrained, so return to Skill 1.
- With zero fixed parameters, the project is under-constrained, so return to Skill 1.

**After decision tree and adversity planning (Skills 5-6):**
- If there are no clear decision points, return to Skill 4, because the project needs more flexibility.
- If every failure mode is existential, return to Skill 2, because the project is too risky.

When a major revision is needed, the protocol begins with a pause to acknowledge that the process caught a problem. Go back to the indicated skill, which is usually Skill 1 or 2, and carry forward what you learned instead of starting from scratch. Then run the revised idea through the workflow again, which the Meta-Framework says is faster the second time. It regards several iterations as better than years spent on the wrong project.